**Programmatic checks in the review of a big eval set**

Programmatic checks are automated inspections of an eval's cases, and they cover the part of a large input set that the app's owner does not read. When the eval for a Claude-powered app has well over a hundred inputs, the owner is not asked to go through all of them. The owner reads a stratified sample, meaning a selection drawn across the different kinds of case in the set, and the checks are relied on for everything else.